**Archive a Vault with curl on `api.anthropic.com`**

The beta Archive a Vault endpoint of the Claude API can be called from curl with a POST that has no body. It archives a vault, an object storing credentials for agents to use during sessions. `$VAULT_ID` holds the vault's identifier, and `$ANTHROPIC_API_KEY` is sent as a bearer token.

```bash
curl https://api.anthropic.com/v1/vaults/$VAULT_ID/archive \
    -X POST \
    -H 'Content-Length: 0' \
    -H 'anthropic-version: 2026-10-21' \
    -H 'anthropic-beta: managed-agents-2026-04-01' \
    -H "Authorization: Bearer $ANTHROPIC_API_KEY"
```